**New to this. If I skip the approval callback on the TypeScript computer toolset, does the SDK prompt me by default before it clicks things?**

It does not. The Anthropic TypeScript SDK's beta computer toolset (`computer_toolset_20260801`) has no built-in prompt. Approval comes from `confirm`, a callback you supply in the options, which is asked before each call runs. Without one, nothing is asked, and that includes clicks.

You can't always leave it out, though. The `BetaAbstractComputerToolset20260801` constructor requires a `confirm` while any of the `type`, `key` or `hold_key` tools is enabled:

```ts
const desktop = new MyDesktop(backend, { confirm });
```

`MyDesktop` is your subclass and `backend` reaches your desktop. Disabling those three tools lifts the requirement but doesn't stop key presses, since the `text` of a click, scroll or drag still reaches your driver.